# Questions and answers: reading an organization's state through the Claude API beta

**How can an administrator see who belongs to the organization?**
List Users, `GET /v1/organizations/users`, lists the organization's members. For one person, Get User at `GET /v1/organizations/users/{user_id}` retrieves the member by user ID.

**Which call shows whether the IP allowlist is enforced?**
Get IP Allowlist does. `GET /v1/organizations/ip_allowlist` retrieves two things: the organization's IP allowlist and whether it is enforced.

**Where are the Compliance Settings read?**
They come from `GET /v1/organizations/compliance_settings`. A `POST` to that path updates them.

**How are the service accounts in a workspace listed?**
`GET /v1/organizations/workspaces/{workspace_id}/service_accounts` lists service account workspace members, and `GET /v1/organizations/workspaces/{workspace_id}/service_accounts/{service_account_id}` retrieves one. The writes share these paths: `POST` on the shorter one creates a member, while `POST` and `DELETE` on the longer one update and delete it.

**Does an Admin API key work for those service account calls?**
No. All five endpoints for service account workspace members, the two reads included, require an OAuth access token with the `org:admin` scope, and Admin API keys are not accepted.

**Where does that token come from?**
There are two routes. One is a workload identity federation rule, and the other is the command `ant auth login --scope org:admin`.